Ingrid directs fundraising for a wildlife charity and is sure some of its social ad money brings in nothing. She wants to know where it goes and how to fix it, but no fix should take effect until she says yes.

In the Adspirer Social Ads plugin for Claude, made by Adspirer, she can run:

```
/wasted-spend
```

The command finds Meta and TikTok ad spend that is not converting, such as campaigns, ad sets, placements and tired creatives. It then proposes fixes, and those fixes are applied only after she approves. This follows the plugin's general rule that every spend change needs the user's approval. Ingrid can read the list of non-converting spend, consider each proposed fix, and approve the ones she wants applied.